**Smoke test output: first clock lines**

The smoke test published with the Claude Cookbook notebook "Multi-agent teams under latency pressure and budgets" (September 18, 2026) printed the clock lines each agent was shown. The lead agent began at `[elapsed 0s]`. It spawned four helpers at 4 seconds, and each helper's first line was `[elapsed 4s]`. This confirmed that helpers see the team's elapsed time, not a clock of their own starting at zero.

```text
lead     [elapsed 0s] -> [elapsed 4s] -> [elapsed 5s] -> [elapsed 6s]
helper1  [elapsed 4s]
helper2  [elapsed 4s]
helper3  [elapsed 4s]
helper4  [elapsed 4s]
```